To steer a research project that needs frequent course correction, a researcher first maps the project's decision tree, then settles on a rhythm for alternating between hands-on execution and evaluation, and finally works through the decision at each major branch. Those three steps are Phase 1, Phase 2 and Phase 3 of the workflow in the Decision Tree Navigation skill ("The Altitude Dance"), which Anthropic includes in its bio-research plugin.